**I typed `github.com/anthropics/anthropic-sdk-c#` into my browser and got nowhere. What's the naming pattern for Anthropic's SDK repos?**

The C# repository spells the language out as `csharp`, so the address is `https://github.com/anthropics/anthropic-sdk-csharp`. All of Anthropic's SDK repositories follow the form `https://github.com/anthropics/anthropic-sdk-<language>`, and there are eight of them:

- Python: `anthropic-sdk-python`
- TypeScript: `anthropic-sdk-typescript`
- Java: `anthropic-sdk-java`
- Go: `anthropic-sdk-go`
- Ruby: `anthropic-sdk-ruby`
- C#: `anthropic-sdk-csharp`
- PHP: `anthropic-sdk-php`
- Rust: `anthropic-sdk-rust`

For the other seven SDKs, the suffix is the language name in lowercase. Each repository sits under the `anthropics` organization on GitHub.